**Decision guide: dose modifications in the clinical-trial-protocol skill**

Anthropic's clinical-trial-protocol skill (anthropics/healthcare repository) drafts preliminary protocols, and its Step 3 subskill governs Section 6.2, Dose Modifications. These questions determine what the skill has Claude write there.

**Does the intervention require dose modifications?** If it is a device, a simple intervention or a fixed-dose drug without modifications, the text is: "No dose modifications are planned for this study. If unacceptable toxicity occurs, study intervention will be discontinued per Section 7." If it is complex chemotherapy, immunotherapy or a targeted therapy with known toxicities, a full Section 6.2 of about 300 lines follows.

**When is the intervention held?** The general principles say typically for Grade 3-4 toxicities. The toxicity management guidelines are more detailed: hold for any Grade 4 toxicity, apart from specific exceptions such as lab abnormalities without clinical sequelae; for Grade 3 toxicity that is symptomatic or clinically significant; for specified organ toxicities at lower grades; and for toxicity that supportive care cannot manage.

**How long does a hold last?** It lasts until the toxicity resolves to Grade ≤1 or baseline. The protocol must specify a maximum, such as 4 weeks, and a toxicity still unresolved at that point means permanent discontinuation.

**What dose follows a reduction?** The template dose level table has four levels. Level 0 is the starting dose at 100%, Level -1 is 75%, Level -2 is 50%, and Level -3 is discontinuation at 0%. Its milligram values (200, 150 and 100 mg) are placeholder examples. The protocol also states how many reduction levels are allowed.

**Can the dose go back up?** A re-escalation policy must be stated, and the answer is typically no. The general principles also require the conditions for permanently stopping the intervention.